**Pinning as a release gate**

Pinning an organization-owned Claude Enterprise plugin splits "uploaded" from "served." While the pin is in place, a version arriving from the Plugins API or from a Git synchronization is stored and advances `latest_version_id`, but members do not receive it until someone chooses it. That keeps them on the current version while the new build is scanned and tested. The trade-off is permanence, since a pin cannot be undone.